Tomasz maintains a logistics app and keeps reading advice about how hard Claude Code should work on a task. He would prefer to see the difference on his own machine than trust someone else's numbers.

The setting he wants to test is Claude Code's effort level, which tells the model how many resources (tokens, tool calls, overall work) to spend on a prompt. The way to compare levels is to run one identical prompt three times on one model: once at low, once at the default, and once at max.

Each run is a separate, fresh session launched in its own empty folder, and all three folders sit outside any repository. Tomasz needs three sessions because `/usage` reports only the session he is in, so he records each token count himself and assembles the comparison afterward.